**Why async tools on the Claude API widen the opening for prompt injection**

An async tool on the Claude API is a tool whose result can appear much later in the conversation than the call that started it. Claude goes on working in the meantime, and this gap makes it easier for an attacker to pass off fake text as the result that is still pending.

The underlying attack is indirect prompt injection, and it isn't limited to async tools. Any tool can return text that the developer doesn't control: a support ticket, an email, a build log, a fetched web page. Someone who can influence that text might plant instructions in it that try to steer Claude somewhere else.

Async calls add a specific variant. Suppose an agent has asked for a refund to be approved and is waiting for the answer. Before the answer comes, a second tool returns a customer's email that was written to resemble the approval. Text in one tool's output can look like the result of a different call that is still running, and Claude may take it for the real one. If nothing else checks, the refund is paid. The Claude API can't prevent this confusion, so the application has to be designed with it in mind.

The main safeguard is the application's own code. When a deploy, refund or payment needs an approval or a check first, the code enforces that requirement, and Claude's reading of a tool result is never what holds the step back. Timing supplies a second reason that needs no attacker at all: because Claude keeps working while a call runs, it can call the risky tool before the approval or the check has passed.